Effort in the Claude API sets token spend per response, and that spend can go to thinking instead of the visible answer when a prompt fixes the reply length. Anthropic's sweep on Claude Opus 5.5 asked for a recommendation in under 200 words. At `low`, `medium`, `high`, `xhigh` and `max` alike, the visible reply stayed near 400–480 tokens. Thinking tokens carried the difference between the five levels.